EvenUp's AI platform for personal injury (PI) law splits its work into two layers. Claude models handle the reading, the extraction and the reasoning. On top of that, EvenUp contributes PI data, domain expertise and proactive automated workflows. Anthropic's case study on EvenUp reported that firms using the platform had resolved more than 200,000 cases and secured more than $10 billion in damages for injury victims.